Anthropic's October 27, 2026 article on Claude Code costs on Google Cloud argues for guiding developers with guardrails instead of restricting them with arbitrary caps. Its reasoning is that high-cost sessions are often high value and generally belong to power users. Waste, it says, "tends to sit in the long middle of heavy spenders." It gives two examples: using Fable for a daily routine that Sonnet can easily handle, and a forgotten scheduled task that keeps running automatically.